**Fields of the `project_tags` object**

The `project_tags` object describes the labels on one claude.ai project, and the beta Admin API for Claude Enterprise returns it both when you set tags and when you read them. It carries `type`, `claude_project_id` and `tags`. Following a change, `tags` lists every tag that the project has, not just the ones in the request. Following a removal, it lists those that remain.

```json
{
  "type": "project_tags",
  "claude_project_id": "claude_proj_01KGp4eZNug9ri4kE35RSppq",
  "tags": {
    "cost_code": "CC-4410",
    "team": "research"
  }
}
```